Planning a rotation schedule for Claude Developer API keys starts with finding out when each key ends. To check by eye, open the Claude Console, where the API keys table lists the expiration of each key. To check from code, use the Admin API: both Retrieve API Key and List API Keys report the expiration in a field named `expires_at`.